**Q: I put permission rules in `~/.claude/settings.local.json` so they'd be global, but Claude Code ignores them in my projects. What did I get wrong?**

The file is the wrong one. Although it lives under your home directory, `~/.claude/settings.local.json` is still local scope, so Claude Code reads it only in sessions you start in your home directory itself and not in every project.

Permission rules meant for all your projects belong in user settings. Move them to `~/.claude/settings.json`, or to `$CLAUDE_CONFIG_DIR/settings.json` when the `CLAUDE_CONFIG_DIR` variable is set.